**Reading what changed on an API key**

Changes to an API key's name, status or workspace can be traced through the Claude Compliance API. Each change is described by an object whose `type` is "name", "status", "workspace" or "unspecified", paired with the strings `previous_value` and `current_value`. Those objects make up the `updates` array, which is optional, while `api_key_id` gives the tagged ID of the key that was updated. The activity in `GET /v1/compliance/activities` that carries them has the type `platform_api_key_updated`.